Clear discovery, reliable orchestration and consistent performance are the three benefits Anthropic names for combining skills with the Model Context Protocol (MCP), which connects Claude to third-party tools. Its December 19, 2025 article explains each one. For discovery, the skill encodes institutional knowledge about which sources matter for which tasks. For orchestration, the skill defines the sequence explicitly so that multi-step workflows become predictable. For performance, the skill defines what "done" looks like for a team: the right structure, level of detail and tone.